`uitoolkit.onSessionJoined()` and `uitoolkit.onSessionClosed()` are the session event listeners of the Zoom Video SDK UI Toolkit, Zoom's pre-built video chat interface. Each one takes a callback function. The counterparts `offSessionJoined` and `offSessionClosed` unsubscribe a listener when given the callback. The partner-built Zoom plugin for Claude shows all four:

```javascript
uitoolkit.onSessionJoined(() => {
  console.log("Session joined");
});

uitoolkit.onSessionClosed(() => {
  console.log("Session closed");
});

uitoolkit.offSessionJoined(callback);
uitoolkit.offSessionClosed(callback);
```